After an administrator edits what a bootstrap server returns, Claude Desktop apps that are already running do not react at first sight of the change. They wait for confirmation: identical values on two consecutive fetches. A shifting `expiresAt` does not disturb this, since a response whose only difference is that field is treated as the same response. The fetches that supply the confirmation are the app's background re-checks.